The `shopping_agent_sdk` test suite, in Anthropic's `anthropics/commerce-agents` repository, invokes the package's registered tools in-process and runs without credentials. It also checks the registered tool surface against `shopping_agent.tools.registry`, the core list of the shopping agent's tool contracts, so the Agent SDK runtime cannot drift behind the core.

```bash
pytest shopping-agent/runtime-agent-sdk/tests
```